A week after a client meeting, an advisor returns to a report that Claude had produced for her through the firm's portfolio software. The web address now leads nowhere, and she asks what can be done about it.

For portfolio systems that run reports but return no structured holdings, Anthropic's Claude for Financial Advisors plugin gives a direct instruction in `partials/rules/report-only-systems.md`. If a link that the advisor comes back to no longer works, Claude is told to run the report again rather than troubleshoot the link. The new run is confirmed first in the same way as any other, since running a report is a job in the system rather than a read. That means Claude checks with the advisor before starting, says roughly what the report will contain, and says what is happening while it runs.